When Claude Managed Agents (beta) refuses to create a session for an agent with Model Context Protocol (MCP) servers, an unreachable server or a rejected credential is not the reason, since neither is validated at creation. Two causes are worth checking. A 400 error can mean that the environment uses `limited` networking and one declared server's host is not allowed there. The other possibility lies at the organization level: an admin has switched off the MCP connector in the Claude Console, a setting that Amazon Bedrock does not offer.